**Bookmarks panel actions and the learning checklist in VS Code**

*Q: We use Claude Code in VS Code through Bedrock. A colleague told me the beginner checklist isn't offered on that setup. Still true? And can I do anything with text I highlight in my bookmarks?*

A: Your colleague's information is out of date. Claude Code 2.1.359 (January 5, 2027) added the Learn Claude Code checklist in VS Code on Bedrock, Vertex, Foundry and gateways, so a Bedrock setup like yours is included. As for bookmarks, the same release added two actions for text selected in the Bookmarks panel in VS Code: Quote and Side question. Select the text in the panel first, then choose whichever of the two you want.